**Proving that sign-in works for an internal wiki tool**

A platform engineer at a logistics company has made the internal wiki searchable from Claude. The wiki's Model Context Protocol (MCP) server and its identity provider both sit on the private network. She set up an MCP tunnel in Claude Enterprise, which lets Claude reach those servers through tunnel hostnames, and an Owner added the connector. Before announcing it to dispatchers, she wants proof that a person can log in.

The check is to sign in as a member would:

1. Use a device that can reach the authorization endpoint, the URL of the OAuth sign-in page.
2. In claude.ai, open your own connector settings and connect the MCP server's connector.
3. Sign in and approve access.

These steps exercise both callers in the OAuth flow: the browser and Claude. Success means that the connector shows as connected.